Victor stores Claude's responses as JSON and loads them back into SDK types with his own serializer settings. After an upgrade, his test that a repeated key gets rejected began to fail, and his custom converter's breakpoint stopped being hit.

Version 13.18.0 of the Anthropic C# SDK (2026-12-07) explains it. That release sped up deserialization of unions, the types that hold one of several variants, by having them read their JSON the way models already did. Two effects apply when a union is deserialized with your own `JsonSerializerOptions`. The setting `AllowDuplicateProperties = false` no longer rejects a repeated property name inside the union, and a custom `JsonConverter<JsonElement>` is no longer consulted for the union's value.

Reads through the client are unaffected, so only Victor's own loading code changes behavior. If he needs duplicates rejected inside unions, he can't rely on that option.